A limit reset in Claude restores usage against a limit, such as the five-hour session limit or the weekly usage limit, depending on its type. It has no effect on two billing items. Extra usage that has already been billed isn't refunded, and the usage credit balance doesn't change. Limit resets are given occasionally to eligible plans.